**Default routing and its missing recommendations**

Default routing is what Claude API server-side fallback uses when it is set to `"default"`. For some refusal categories, default routing has no recommended model. A request declined under one of those categories can therefore come back with `stop_reason` set to `refusal` even though fallback is set up. The developer may then retry on another model in their own code, as long as the category allows it.